# Questions and answers: kits, weights and network use in Binder Gauntlet

Binder Gauntlet is Anthropic's Claude Code skill for designing de novo miniprotein binders with open-source tools.

**Where do accelerated builds of the tools come from?**
From `github.com/anthropics/uplifting-biomolecular-modeling`, a public release linked from Anthropic's September 2026 research post on biomolecular modeling. It has one kit per tool, 36 altogether.

**Is that release kept up to date?**
No. It dates from 17 September 2026, is published as-is without maintenance, and was unchanged as of 27 October 2026. The Binder Gauntlet guide says to record the builds used in the run notes.

**Does one licence cover everything?**
Apache-2.0 covers the kit code. Upstream tools keep their own licences, found in each kit's folder, and the guide advises checking each one.

**Are model weights included?**
They are not. Providers supply them under their own terms, which each kit's `STOCK.md` names.

**Do the tools need network access during a run?**
No. Target files and weights are fetched in advance, and on a cluster the weights are baked into the container image. The Claude Code session itself still sends what it reads to the model service.

**Does a kit give the same numbers as the original tool?**
That depends on the mode. `off` is the unmodified tool and `exact` returns the same outputs faster. `fast`, which most kits run when no mode is named, is quicker again with small documented numeric differences. `big` uses the least GPU memory, for inputs the other modes cannot hold. Some kits lack some modes. Controls and candidate designs should share one mode, recorded in the run's tool-description file, `TOOLS.md`.